**A colleague mentioned partner examples for the Claude browser and computer toolsets on GitHub but couldn't recall the repos. What should I clone?**

Three partners have code there for these toolsets, which are in beta in Anthropic's Python and TypeScript SDKs:

- The Browserbase toolset is the repository `browserbase/claude-cua-toolset`.
- The Browser Use quickstart is in `browser-use/browser-use`, under `examples/integrations/toolsets-for-claude`.
- The E2B example is in `e2b-dev/e2b-cookbook`, under `examples/anthropic-computer-use-orangehrm-js`.

The last two are folders inside a repository, so go to those paths after cloning. If you then run a browser driver against more than a throwaway browser, first write a URL policy, because the SDK checks no URL otherwise, and use a profile that isn't signed in to any account whose data or actions you wouldn't hand to Claude.